"Putting it all together and next steps" is a section near the end of the Claude Academy course "AI Capabilities and Limitations". It includes two lessons, "When Properties Collide" and then "Next Steps". The section is placed after the four core topic sections of the course, which are Next Token Prediction, Knowledge, Working Memory and Steerability.